During diligence on a distributor, a credit analyst finds a large payment to end a lawsuit. Management calls it a one-off, but the analyst has not yet checked whether similar payments appear in other years. According to the datapack-builder skill, part of the investment-banking plugin in Anthropic's financial-services GitHub repository, a legal settlement is added back to EBITDA (earnings before interest, taxes, depreciation and amortization) only if it is a truly isolated incident.

Deciding that involves assessing recurrence risk, which the skill frames as one settlement versus a pattern of litigation. It also means considering whether such costs are normal course of business for the company. The nature of the settlement must be documented in the data pack, the standardized Excel workbook that the skill produces.